`exhausted` is a `retry_status` type on `session.error` events in Claude Managed Agents (beta, Claude API). It means the current turn is dead, the session returns to idle, and the client may send a new prompt. User messages that the agent has not yet read stay queued for a later turn. With `async_tools` enabled on the session, it can instead stay `running` with no time limit. The client can send a new prompt before it goes idle, but doing so can end open tool calls. The session can also go idle with `requires_action` if a tool call still waits on the client.